**Getting current employment data to an AI tool**

Every Monday, Hana, a finance analyst, exports spreadsheets of staff data and pastes parts of them into an AI tool. By Wednesday the numbers are stale. Her company employs people through Remote, which operates global employment, and she wants the AI tool to see the real records directly.

Remote MCP is Remote's connector for this. According to Remote's listing in the Claude marketplace on claude.com, Remote MCP "gives any AI tool a live, secure connection" to Remote's global employment infrastructure, which covers contracts, payroll, compliance, legal entities, org structure, and time off. A live connection addresses Hana's problem of copies that go out of date. The listing says "any AI tool," so Remote does not limit the claim to one assistant. To use it with Claude, Hana selects "Add to Claude" on the listing.